**Q: Where do the extraction rules in Anthropic's clinical-note-extract skill come from? Were they picked as general good practice?**

They trace to specific failures. The clinical-note-extract skill, part of the healthcare plugin in Anthropic's GitHub repository anthropics/healthcare, pulls structured fields out of clinical notes. It includes a reference file, `failure-modes.md`, that catalogs eight failure modes. According to that file, each worker rule in `rules.md` exists because the failure it prevents was observed and measured in real chart-abstraction work at academic medical centers. The file says the same of the orchestrator's completion report in `SKILL.md`. A worker here is the subagent that reads a single note, and the catalog pairs each of the eight failures with the rule or step that guards against it.